**The `Condition` block of `TranscriptsWritesNamingTheKey`**

`TranscriptsWritesNamingTheKey` allows `s3:PutObject` on `transcripts/*` in the review-only Amazon S3 Terraform file for Enterprise Frontier Safeguards (EFS). Its three `StringEquals` tests fix the session's source identity, the encryption mode (SSE-KMS) and the bucket key's full ARN. The `Null` test demands an `If-None-Match` header, which makes S3 refuse a write onto a taken name.

```hcl
Condition = {
  StringEquals = {
    "aws:SourceIdentity"                             = "anthropic-efs-transcripts"
    "s3:x-amz-server-side-encryption"                = "aws:kms"
    "s3:x-amz-server-side-encryption-aws-kms-key-id" = aws_kms_key.retention.arn
  }
  Null = { "s3:if-none-match" = "false" }
}
```